**When Claude Code denies instead of asking, as a mode**

Suppose a Claude Code session refuses each call that normally needs a prompt, yet still reads files in its working directories, performs actions that require no approval, and uses tools already allowed with `permissions.allow` rules or `/permissions`. It also rejects `AskUserQuestion` and certain other calls despite an allow rule for them. This is the behavior of the `dontAsk` permission mode. The automatic denial isn't absolute, since an installed mod can approve some of the affected calls in some setups.